**Briefing for Claude Enterprise administrators**

Four entries in Claude's changelog affect how an organization manages, restricts, and measures Claude.

**More products in the Enterprise Admin Console.** Admins who manage Claude Desktop from the Enterprise Admin Console can now use the same console for other products. The additions are Claude Code and Claude for Excel, PowerPoint, Word, and Outlook. This capability is in beta.

**Microsoft Purview sensitivity labels.** An organization can now pick Microsoft Purview sensitivity labels, and Claude won't read the content of Microsoft 365 files and email that carry the chosen labels. The feature is a public beta that is rolling out on Enterprise plans. It works on a best-effort basis, which is a limit that administrators should keep in mind when they describe it to colleagues.

**Computer use.** The computer use feature is reaching Team and Enterprise plans gradually, in beta. It remains off for an organization until an Owner or Primary Owner turns it on.

**Session counting.** The Claude Enterprise Analytics API has a new rule for chats in Chat and Cowork unified. Such a chat now counts as a session on each UTC day when Claude successfully runs a Bash command, or creates or edits a file, in that chat. The day boundary follows UTC rather than local time. This change is also rolling out gradually.